Users of Yuki's research app complain that they must sign in again whenever their access to a protected Model Context Protocol (MCP) server runs out. She wants the app to renew access quietly.

Refresh tokens fit this need, and the MCP authorization specification (version 2026-07-28, for HTTP-based transports) gives guidance on them for both OAuth and OpenID Connect. Her app is the MCP client. A client that wants refresh tokens SHOULD include `refresh_token` in its `grant_types` client metadata. It MUST keep refresh tokens confidential both in transit and in storage, as OAuth 2.1 Section 4.3 specifies.

Asking is not a guarantee. The authorization server, which issues the tokens, retains discretion, so the client MUST NOT assume that a refresh token will be issued. Yuki therefore writes her token code to work even when the response contains no refresh token.